**Q: How long does a Claude prompt cache entry last? My users sometimes pause for twenty minutes.**

By default, a prompt caching entry on the Claude API has a 5-minute lifetime. Each time the cached content is used, the cache is refreshed at no additional cost, so requests that keep reusing the prefix within the window keep it available. A twenty-minute pause with no other use of that prefix outlasts the default. When 5 minutes is too short, you can use the 1-hour cache duration, which comes at additional cost. On Claude Opus 5.6, for example, 1-hour cache writes are $8 per million tokens, compared with $5 for 5-minute writes.